**Do Agent Skills share a sandbox between requests? I assumed my second Messages API call would land in the same environment as my first.**

Not by default. On the Claude API, Agent Skills (packaged folders of instructions, scripts and resources) run in the code execution container, and that container is an isolated environment. A request gets a fresh container unless it specifies the ID of an existing one.

So two calls that list the same Skills in the `container` parameter still start in separate, new containers when neither names an existing container ID. Listing identical Skills does not link them. If your second request should run in the container from the first, you have to specify that existing container's ID yourself.